A freelance e-commerce consultant, Tiago, has taken on a clothing shop that runs on Nuvemshop. The owner's complaints are varied: shoppers drop off when paying by phone, discount codes may be losing money, and filled carts go unpaid. Before choosing a Claude add-on, Tiago wants to know whether one package addresses all three.

The marketplace listing for Nuvemshop Sales & CRO Skills - Automations.app names the subjects of its 10 skills: product variants, mobile checkout, Pix, installments, Brazilian shipping by CEP, coupon profitability, popup opt-ins, cart recovery, Shopping feeds and GA4.

Tiago can match the complaints to that list one by one. Drop-off on phones falls under mobile checkout, the discount question under coupon profitability, and the unpaid carts under cart recovery. Should the owner later ask about payment or delivery, the same plugin also lists Pix, installments and Brazilian shipping by CEP.